**What is needed before automating Zoom meetings**

Before code can schedule, update or delete meetings through the Zoom REST API, two things have to be in place, according to the Meeting Automation guide of the Zoom plugin (a partner-built Claude plugin in Anthropic's knowledge-work-plugins repository). First comes an app for authorization, and either kind will do: Server-to-Server OAuth or a regular OAuth app. Second comes the right scope, which the guide names as `meeting:write`.